**Q: Maintenance planner here. My understanding is that a scheduled PM window shouldn't drag down availability in the Claude for Manufacturing OEE calculation. Correct?**

Correct. In the OEE reference of the plugin's daily-production-report skill, a scheduled PM (planned maintenance) window is excluded from the availability denominator and is not counted as a stoppage. Availability is run time divided by planned production time, so the window comes out of planned production time before the division.

The reference lists "Planned downtime counted as downtime" as one of four denominator traps. Its reason is that counting a scheduled window as unavailability punishes a plant for doing maintenance correctly.